**Create Plugin Version and the served version**

Create Plugin Version, one of the Claude API's organization endpoints, affects which version of a Plugin an organization's members receive. A Plugin's served version is the one delivered to members. After a new version's files are uploaded with the request below, that new version becomes the served version:

```
POST /v1/organizations/plugins/{plugin_id}/versions
```

One exception applies. If the Plugin's served version has been pinned, the newly created version does not take over as the version served to members.